Three Docker Compose hosts serve a construction firm's project-estimating tools to Claude. The first host and its two added hosts all used tokens from the payroll team's Claude Enterprise MCP tunnel before the ID was corrected. The developer wants those leftovers shut off and needs to write an exact request.

The request goes to an Owner or Primary Owner, who opens the wrong tunnel's page (payroll's) from **Organization settings > Tunnels** in claude.ai. There the Owner revokes:

- the tokens that the corrected install and its added hosts used on that tunnel
- the certificate authority (CA) that has the corrected install's fingerprint, unless it is being kept

The CA is kept when another install on the wrong tunnel prints the same fingerprint, so the developer compares fingerprints first and includes the result. Any token that a payroll install still uses also stays.